How long can an application keep relying on the Claude models it calls? The answer has two parts: where each model stands in its lifecycle, and what commitment exists about its retirement. For Claude Opus 4.8 the status reads Active (legacy), with retirement not sooner than May 28, 2027. A team running several models can find both kinds of information for every Claude model at https://platform.claude.com/docs/en/about-claude/model-deprecations, the Claude Platform documentation page named "Model deprecations".